**What a Claude API request inherits from its model**

A request that names a Claude model but omits `thinking` and `effort` still gets a behavior for both, and that behavior comes from the model's defaults. For cost analysis, an omitted parameter is a setting chosen by the model.

Two consequences follow. First, if the model's default is to think, the request pays for thinking as output tokens even though nothing in the code asked for it. Someone estimating spend by reading the code can overlook this, because there is no line to see. Second, default effort is not uniform across Claude models. Replace one model with another while leaving `effort` unset, and the request may now run one level higher or one level lower than before.

None of these details should be recalled from habit. Whether a model accepts `effort`, which levels it offers, what happens when `thinking` or `effort` is absent, and whether a feature is offered on Amazon Bedrock, Vertex AI or Microsoft Foundry all shift from release to release. The live Models API or the current documentation gives the present answer.

The model line in the code deserves two more questions. Were this model and this effort level ever swept against an eval, meaning tried at several settings and scored on the application's own tasks? And is the model a generation or two older than the current one in its tier? If so, record it, because upgrading is one of the levers for lowering cost. An upgrade is also a model change, so look up the new model's default effort before leaving `effort` unset.